Sofia manages shared workstations in a design college's computer room. She doesn't want a link on a website or in another program to launch Claude Desktop, which the college runs on a third-party (3P) deployment.

The managed-configuration key for this is `disableDeepLinkRegistration`, a boolean that defaults to false and is available since version 1.6889.0. Set to true, it stops external apps and websites from opening Claude Desktop through claude:// links.

```json
{ "disableDeepLinkRegistration": true }
```

There is a side effect to weigh first. Some plugins bring a connector that users sign in to, and that sign-in returns to the app by a claude:// link. With the key on, the Claude tab offers no sign-in to such a connector. If instructors rely on a plugin's connector, Sofia should expect them to find that sign-in missing.